A teammate at a parking payments app sends over a newer Terraform file and suggests dropping it into the folder that already manages the bucket Anthropic writes to. That setup passed its test long ago, and its roles have names like `anthropic-efs-ingest`.

The suggestion would break a working connection. The bucket is Amazon S3 customer-owned storage for Enterprise Frontier Safeguards (EFS, a beta), where a workspace's Sealed Safety Data is kept. The newer file creates seven IAM roles. Applied in the Terraform folder of a setup whose roles have fixed names, it deletes those roles, and Anthropic loses access to the bucket.

When a fixed-name setup has already passed **Test setup** in the Claude Console, the right action is none: leave the setup as it is, leave its storage destination as it is, and keep the seven-role file out of that folder.